Three numbers, 20, 24 and 16, need checking before several strict schemas go to Claude Haiku 5.5 together. A request may have at most 20 tools marked `strict: true`, 24 parameters outside `required`, and 16 parameters that use `anyOf` or a type array. The counts are summed over every strict schema in the request, so simple tools can exceed them jointly, and further internal limits exist as well. These are the structured outputs complexity limits for Claude 5.5 and earlier models, including Claude Mythos Preview.